`mcp dev` is the command that launches the MCP Inspector, the browser-based testing tool in the Python MCP SDK, for a Python MCP (Model Context Protocol) server. It takes the server file as its argument. The project's Python environment must be activated before the command is run, and the project's README gives the exact activation command.

```bash
mcp dev mcp_server.py
```

Here `mcp_server.py` is the file that contains the server.